Nobody at a three-person subtitle-timing startup wants to look after servers. Their agent needs a GitHub repository of scripts, some uploaded caption files, notes that carry over between jobs, and one uncommon audio package.

A cloud environment in Claude Managed Agents (beta) covers this with nothing for the team to host or operate. Anthropic manages the lifecycle of the sandbox, the isolated container where the agent runs commands. Anthropic also manages the mounting of files and GitHub repositories, and it mounts memory stores at `/mnt/memory/`.

Two decisions stay with the developers. They choose the network rules, which are set on the environment and determine the sandbox's network reach, and they choose any extra packages to install, such as the audio package. The model, prompt, and tools are configured separately, on the agent.